The `[settled]` tag is one of three tiers for model-knowledge citations in the use-case-triage skill of Anthropic's ai-governance-legal plugin (claude-for-legal repository). It marks stable, well-known statutory and regulatory references that are unlikely to have changed. The skill's examples are GDPR Art. 22 as a concept and the existence of Regulation (EU) 2024/1689 as the EU AI Act. A `[settled]` citation should still be verified before certifying, but it has lower priority.